**`clear_at: "next_user_message"` ignores assistant turns**

In the Claude Messages API beta for turn-scoped system messages, `clear_at: "next_user_message"` stops a system message from rendering only when a user message comes after it. Assistant turns don't clear it. An assistant turn paused with `pause_turn`, or a server-side tool loop, adds no user message, so the text still reaches the model on that continuation. Client-side tool loops differ, because a user message carrying only `tool_result` blocks counts. To keep a reminder visible there, append it again after each `tool_result` message.